A graduate student wants a small local server that signs her into Zoom and sends chat messages as herself, and she needs to know which settings the server should load at startup.

Sending as a user is the job of the Zoom Team Chat API. For that user-level case, the Zoom plugin's team-chat setup guide (in anthropics/knowledge-work-plugins) gives a `.env` file with four entries: the app's client ID, its client secret, the OAuth redirect address, and a port.

```bash
# .env file
ZOOM_CLIENT_ID=your_client_id_here
ZOOM_CLIENT_SECRET=your_client_secret_here
ZOOM_REDIRECT_URI=http://YOUR_DEV_HOST:4000/auth/callback

PORT=4000
```

She copies the ID and secret from **App Credentials → Development**. The redirect value shown is the one for local development. Bot JID, Account ID and Secret Token are absent because only the Chatbot API requires them.